A DevOps engineer at a university research lab keeps each team's Claude Code rules in version control and is writing a script to push them out. Some teams have never had rules of their own, while others have old ones. He wonders whether his script needs two different calls.

It needs one. The Claude API's beta endpoint Set RBAC Group Claude Code Managed Settings creates or replaces an RBAC Group's Claude Code managed settings:

```
POST /v1/organizations/claude_code/managed_settings/rbac_groups/{rbac_group_id}
```

RBAC Groups are the groups that members of an organization belong to, and `{rbac_group_id}` in the path identifies which group is being set. For a group with no managed settings yet, the POST creates them. For a group that already has some, the POST replaces them. To see what he is about to overwrite, the engineer can first send a GET to the same path, which retrieves the group's current settings.